The `AnthropicInferenceAccess` managed IAM policy for Claude Platform on AWS allows inference and reads but leaves out a defined set of write permissions. It does not grant file creation or deletion, skill management, user profile management, workspace mutation, encryption key management, or telemetry destination management. It also omits every Claude Managed Agents write action: create, update, archive, delete, process, and rotate.